A shared proxy address on an IP allowlist comes with a risk. IP allowlisting, in beta for Claude Platform and Claude Enterprise organizations, admits covered requests according to the public address they arrive from. If that address belongs to a shared proxy, an attacker holding a leaked API key or a stolen sign-in could potentially use the credential by going through the proxy.